Priya runs a small online shop and drafts most of her customer notices with Claude. She is tired of copying each draft into another window to send it, and she wants to know whether Claude can work with her email service directly.

If her service is Mailtrap, the Claude marketplace on claude.com lists a plugin for it. The Mailtrap plugin is described there in one line: "Send emails and manage templates using Mailtrap". That covers both of her needs, since she sends notices and also keeps reusable templates for them.

To set it up, she opens the listing at `https://claude.com/marketplace/plugins/mailtrap` and selects "Add to Claude", which opens in a new tab.